High productivity in an existing setup does not mark someone as an early adopter of coding agents; such people may resist at first, and unexpected people may take to the tools instead. For that reason, early adopters and power users are hard to pick out ahead of time. DoorDash co-founder Andy Fang made this point in an Office Hours interview while agreeing with Boris Cherny's advice to give everyone tokens rather than start with a pilot.